Some Claude prompts contain parts that update on different schedules, and some developers want to decide precisely which content enters the prompt cache. Automatic caching, with its single top-level field, leaves placement to the system. For these needs, attach `"cache_control": { "type": "ephemeral" }` to the chosen content blocks in the Messages API request; markers set this way are called explicit cache breakpoints.